The Claude API's spend limit increase request endpoints list, retrieve, approve and deny those requests for an organization. List Spend Limit Increase Requests orders results most recent first, and Get Spend Limit Increase Request retrieves one. The approve and deny actions apply to a pending request.

```
GET  /v1/organizations/spend_limit_increase_requests
GET  /v1/organizations/spend_limit_increase_requests/{spend_limit_increase_request_id}
POST /v1/organizations/spend_limit_increase_requests/{spend_limit_increase_request_id}/approve
POST /v1/organizations/spend_limit_increase_requests/{spend_limit_increase_request_id}/deny
```